Henrik, a retired surveyor, is careful about unfamiliar names online. After being asked to confirm his age for Claude, he notices that the check involves a company called Persona, which he has never heard of. He had assumed Anthropic would look at his details itself, and he wonders whether the outside name makes sense.

It does. Age verification for Claude is carried out by third-party age verification providers, and Anthropic uses two of them: Yoti and Persona. A user who needs to show that they are 18 or over does so through one of those two companies, starting from the verification link in the notification email. The available ways of verifying may vary, and the IDs that are accepted differ by country and provider.